Thinking blocks generated by Claude Fable 5.1 (`claude-fable-5-1`) are bound to the model that produced them. Just three other models can read them: Claude Mythos 5.1 and the later Claude Fable 5.2 and Claude Mythos 5.2. Every other model drops the blocks. This binding is one of three breaking changes that Claude Fable 5.1 introduced over Claude Fable 5.